None of the open counts on the claude-for-manufacturing plugin's Quality Register page include items that have been closed. Those items still appear, but in a collapsed closed section, each with the time the user said to close it, taken from the `closed_at` field. The quality register record contract in the GitHub repository anthropics/claude-plugins-official applies this handling to any row whose `status` is `closed`.